A clinic supervisor who picks a practice area that already has a guide gets a choice about how to proceed. They can look at the current contents first, work through the guide revising one section at a time, or begin again and overwrite the old file. These three options are offered by the `/legal-clinic:build-guide` skill of Anthropic's legal-clinic plugin for law school clinics.